**I just subscribed our endpoint to some new Anthropic organization webhook events. From here on I can simply wait for them, correct?**

Waiting isn't enough, and this is one of the moments to catch up. Anthropic doesn't tell you about dropped or skipped events in this Claude API beta, so check for yourself at a regular interval, such as once a day, and also:

- when you first add event types to an endpoint
- after your endpoint has an outage
- after you turn an endpoint back on

Start each catch-up by confirming that the endpoint's `state` is `enabled`. Next, inspect the resources behind every event group you use: list user profiles by enforcement status, list and validate encryption keys, and list customer-owned storage buckets.